Ingrid maintains an open-source charting library hosted on GitHub. Just before boarding a ferry she thinks of a refactor she wants done, and she would like to describe it, pocket her phone, and have the work continue without her.

A Claude Code cloud session suits this. It is a session that runs on cloud infrastructure, Anthropic-managed by default, and she can reach it from the Claude app for iOS or Android. Both of her conditions match the case for choosing one: the repository is on GitHub, and the task should keep running after she puts her phone away.

She signs in with her claude.ai account, which cloud sessions require, and taps **Code**. With GitHub connected, she selects the repository and branch, describes the refactor, and submits it.